**Is a failed low-effort run enough evidence to cross a cheaper Claude tier off my list for good?**

Not while the prompt still carries cruft, meaning leftover material from the older model and prompt you are migrating away from. The failure can belong to the prompt and not to the model. In a measured migration on an ordinary-workload eval, the tier below the starting one failed at low effort under the surviving cruft. A later step of the cost search re-probed that same tier and effort with a clean prompt, and it passed and turned out to be the eventual winner. Treat a fail under an uncleaned prompt as provisional, and re-probe the cheaper tier once the prompt is clean.